**Every time I compare preclinical studies I lose hours opening notebook entries and pasting numbers into one document. Which parts of that could Claude take over?**

Claude can handle the gathering, the comparing, and the writing. When it is connected to your research platform, Benchling for example, Claude retrieves data from multiple notebook entries and sources, synthesizes comparisons across the experiments, and turns the results into polished reports. Those steps are the tedious compilation work you currently do by hand. Your part is to name the studies you want compared and say what you want to understand about them. The connection to your research data management system has to be set up first, since that is where Claude gets the data.